Lower-severity findings in an eval audit are those that add noise or limit generality without flipping conclusions. They are reported second. Ahead of them come higher-severity findings, the issues likely to make the numbers actively misleading, for example a non-deterministic judge or a noise floor larger than the effect sought. For an eval that decides between Claude models, prompts or configurations, the dividing line between the two levels is the effect on the conclusion.